**Tired of typing `--add-dir ../lib` every single launch. Permanent option?**

Yes. Put the directories in the `permissions.additionalDirectories` setting in your Claude Code settings, and they persist across sessions with no flag needed.

The `--add-dir` flag is the command-line way to give Claude additional working directories to read and edit files in, as in `claude --add-dir ../apps ../lib`, and it suits a folder you need on one particular launch. A directory that Claude Code should be able to reach in session after session belongs in `permissions.additionalDirectories`.